Among the events that a Go loop handles on a Claude Managed Agents stream, one ends the loop with no further condition. An idle status ends it only when the stop reason differs from `requires_action`, and an error event does not end it. Termination always does, and the Anthropic Go SDK's beta API reports it as `anthropic.BetaManagedAgentsSessionStatusTerminatedEvent`.

```go
events:
for stream.Next() {
    switch event := stream.Current().AsAny().(type) {
    case anthropic.BetaManagedAgentsSessionStatusIdleEvent:
        if event.StopReason.Type != "requires_action" {
            break events // conditional
        }
    case anthropic.BetaManagedAgentsSessionStatusTerminatedEvent:
        break events // unconditional
    }
}
```